"403 Resource not accessible by integration" is an error that the Claude Code GitHub Action (anthropics/claude-code-action) hits when it tries to fetch the authenticated user's information using a GitHub App installation token. These tokens have limited access and cannot reach the `/user` endpoint, so the request fails with a 403. The action's FAQ notes that the problem typically affects only agent/automation mode workflows. Interactive workflows, the ones started by @claude mentions, avoid it because they use the comment author's information.